**I left my laptop off for about a month. Now one of my Claude Code background sessions won't open and says its conversation isn't on disk. What happened to it?**

Two things happened in sequence. The session ended while Claude Code's background service was off, and transcript cleanup, which removes old saved conversations, has since deleted this one. That combination produces the error "This session's saved conversation is no longer on disk", and a machine that was off for weeks is a typical cause.

Opening the row of an ended background session normally resumes its saved conversation. Here nothing is left to resume, so Claude Code refuses to open it. It does not re-run the session's original prompt without asking you. Versions before v2.1.248 re-ran the prompt instead of refusing.